**Second key needed for spend data?**

*Our Claude Enterprise primary owner already issued us a key with `read:analytics` for adoption reports. Now we want token costs, and later a list of pending members. Do I go back for more keys?*

For token costs, no. An Enterprise Admin API key with the `read:analytics` scope, also called an Analytics API key, works with the Usage and Cost Analytics API in addition to the Claude Enterprise Analytics API.

The member work is different. Admin API endpoints, such as the ones for members and invites, are outside what `read:analytics` allows, and an Enterprise Admin API key needs other scopes to call them.